"Hole diameter 0.512 in" gives a measured condition, while "hole too big" gives only a description. The first wording is the one to use when recording what was found on a nonconforming part, wherever a measurement is possible. That guidance comes from the NCR contract of the claude-for-manufacturing plugin in Anthropic's claude-plugins-official repository, which governs the nonconformance reports that the `ncr-writeup` skill emits.